An AI application with several Model Context Protocol (MCP) servers configured must know which of them offers tools, which offers resources or prompts, and which supports real-time updates. It works this out from the capabilities that each server revealed during discovery, done through `server/discover` in protocol version `2026-07-28`. Connecting to the servers and keeping their discovered capabilities for later is the job of the application's MCP client manager.